The head of research at a publishing house asks Priyanka for last quarter's Claude numbers, but only for the editorial department. Priyanka, an admin on the company's Claude Enterprise account, does not want to pick editors out of a company-wide list by hand.

She doesn't need to. Admins can filter the Claude Enterprise analytics dashboard by their SCIM groups. SCIM is a standard for provisioning users and groups from an identity system, and the publisher already has an editorial group defined this way. Priyanka applies that group as the filter, and the dashboard narrows to those people, showing their usage and cost. Alongside the cost it lists output such as artifacts created, files edited, and skills and connectors used, which gives the department head what was produced as well as what it cost.